Release policy at a hotel software firm says that nothing still in preview goes into the guest concierge chatbot. Diego prototyped its second-try logic on the Claude API, production runs on Microsoft Foundry, and a Google Cloud region is planned. His lead asks whether the approach is production-grade everywhere.

The logic detects `stop_reason: "refusal"` and sends the request to another Claude model. Retrying a refused request this way has stable status on all seven platforms listed for it:

- Claude API
- Amazon Bedrock
- Amazon Bedrock (bedrock-runtime)
- Claude Platform on AWS
- Claude Models on Google Cloud (Anthropic managed)
- Claude Models on Google Cloud (Google managed)
- Microsoft Foundry

The prototype, the production deployment and either Google Cloud option all satisfy the policy. Diego also notes that a retry can itself be refused, so the concierge needs its own message for guests when every model declines.